Before any AI governance specifics come up, a new user answers quick questions about who will be using the tool and what is connected to it. According to the skill that asks them, the answers affect the way the plugin operates and leave its capabilities unchanged. These preliminary questions form Part 0, headed "Who's using this, and what's connected," of the setup interview run by the `cold-start-interview` skill in Anthropic's ai-governance-legal plugin, part of the claude-for-legal repository.